# What `initializationResult()` Returns in the TypeScript Agent SDK

When a TypeScript Agent SDK session starts, the SDK sends Claude Code an `initialize` request. The data describing the session is available from `initializationResult()`, whose return type is `SDKControlInitializeResponse`.

Six fields are required: `commands` (`SlashCommand[]`), `agents` (`AgentInfo[]`), `output_style` (a string), `available_output_styles` (a string array), `models` (`ModelInfo[]`) and `account` (`AccountInfo`). The other five are optional, and each has its own rules.

**`hooks_applied`** tells you whether Claude Code registered the `hooks` that the `initialize` request carried. That request goes out once at session start and again on every `reinitialize()` call. The field needs Agent SDK v0.3.238 or later, and Claude Code leaves it out when the request had no hooks.

**`claude_code_version`** is the Claude Code version of the process running the session's turns. The `SDKSystemMessage` init message carries the same value, but this field lets you read it before the first turn. It needs Agent SDK v0.3.296 or later, which bundles Claude Code v2.1.296. If it is `undefined` and you set `pathToClaudeCodeExecutable`, point that option at Claude Code v2.1.296 or later.

**`fast_mode_state`** is `"off"`, `"cooldown"` or `"on"`. On Claude Code v2.1.219 or later it is always reported, and **`fast_mode_disabled_reason`** accompanies it with a reason code when something blocks fast mode, so an app can explain the block without working out availability itself. Before v2.1.219, the state was omitted when fast mode wasn't available, and no reason was ever sent.

**`sdk_mcp_manifests_parked`** pairs with the request's `sdkMcpServerManifests` field. Both serve in-process SDK MCP servers built with `createSdkMcpServer()`, and an application neither sets nor reads them. Its values are `"parked"`, `"already_connected"`, `"protocol_version_mismatch"`, `"malformed"` and `"not_honoured"`.